**Q: I set `append` in one Agent SDK script. Will my other scripts pick it up, or is it saved somewhere?**

It isn't saved. In the Claude Agent SDK, `systemPrompt` with `append` (your text added to the `claude_code` preset, the Claude Code CLI's prompt) lasts for the session only. A fully custom `systemPrompt` string behaves the same way. Both are managed in code, version-controlled with your code, and reused only by duplicating that code.

For instructions that persist, choose one of the file-based methods. CLAUDE.md is a per-project file that travels with the project in version control. Output styles are saved as files and can be reused across projects, with user or project scope.